**Questions and answers: tokens and credentials in the MCP Inspector web client**

**Does the Network tab delete the credentials it masks?**
In most cases it does not. Credential values in headers and bodies appear as `••••••••`, while the log keeps them as sent. A **Reveal** toggle on each body and each headers table shows them.

**Why can some values not be revealed?**
They were removed when the entry was captured. This applies to a URL's credential query parameters, webhook signing secrets, and truncated JSON bodies.

**What does Export write?**
It writes redacted copies. The Protocol and Console tabs otherwise display traffic as sent, so do not assume the same masking when viewing them.

**What stops a hostile web page from reading the session token?**
The session token is a per-launch value that guards the backend's `/api/*` routes, and it is injected into the page. Against DNS rebinding, the defense is the `Host` header check that runs before every route. The origin allow-list cannot do this job, because a same-origin `GET /` arrives with no `Origin` header for it to examine.

**Can a link trigger a tool call without the token?**
It cannot. A deep link can open an MCP App (a tool that carries UI) using three parameters:

```
openApp=<toolName>&appArgs=<base64url(JSON)>&autoOpen=<token>
```

`openApp` selects the tool, and `appArgs` provides arguments that are merged over the tool's schema defaults. `autoOpen` fires the call automatically, so it carries the same mandatory gate as the link's `autoConnect` parameter: its value must equal the session token, which only whatever started the server knows.